**Bitmovin connector for Claude**

The Bitmovin connector is listed in the Claude marketplace at claude.com/marketplace/plugins/bitmovin-connector. It links the Bitmovin platform to Claude. Its marketplace entry sums up the purpose in one line: "Connect Bitmovin to access player, observability, encoding, ads and more in one place". Once it is added, a user can reach those parts of Bitmovin from inside Claude.